The Highspot by Seismic plugin, a Claude marketplace listing aimed at sellers, names seven tools. In the order the listing gives them, they are `search_content`, `get_content_answer`, `get_deal_answer`, `lookup_deal`, `get_content_recommendations`, `get_item_content` and `generate_pitch`. Four of the names contain the word "content", two contain "deal" and one contains "pitch".